The report Hamid's script saves still shows an old citation, although the agent replaced it during a revision. His Python code remembers the text from the last time the file was written in full and ignores every other event.

The cause is how Claude Managed Agents (beta) records file changes in `agent.tool_use` events, the log entries for tool calls. A `write` call carries the full file in `ev.input["content"]`. An `edit` call carries an `old_string` and `new_string` pair instead. Keeping only the `write` content misses changes made by later edits. Hamid should take the `write` content and apply each later `edit` in order. For each of the file's events `ev` from `client.beta.sessions.events.list` in Anthropic's Python SDK:

```python
if ev.name == "write":
    content = ev.input["content"]
elif ev.name == "edit":
    content = content.replace(ev.input["old_string"], ev.input["new_string"], 1)
```